`client.Beta.Organization.ClaudeTag.Bundles` is the beta entry point for Claude Tag bundles in the Anthropic Go SDK (anthropic-sdk-go). A bundle is an organization resource identified by a bundle ID, and it has five sub-resources: `Plugins`, `Repositories`, `Credentials`, `Domains` and `Targets`. Every endpoint behind those five starts with `/v1/organizations/claude_tag/bundles/{bundle_id}/`.

```go
client.Beta.Organization.ClaudeTag.Bundles.Plugins
client.Beta.Organization.ClaudeTag.Bundles.Repositories
client.Beta.Organization.ClaudeTag.Bundles.Credentials
client.Beta.Organization.ClaudeTag.Bundles.Domains
client.Beta.Organization.ClaudeTag.Bundles.Targets
```